**Where to set `sshTransport`**

`sshTransport` selects the SSH connection engine for Code in Claude Desktop on 3P, and it should be set in every place where settings are managed. The reason is precedence. A bootstrap server (a server that returns configuration to the app) or the Admin Console overrides the value from device management even when its own configuration leaves `sshTransport` out entirely.